**Runner and session tokens**

Runner and session tokens in a Claude Code setup with a self-hosted Agent Proxy work, by default, only through an Agent Proxy for their environment. The runner is the pod, VM, or container that takes a session, and the session is the Claude Code process doing the work. The default has exceptions, since some tokens also work without the proxy.